Marking a block inside `messages` in a Claude Messages API request caches more than that one block. The request's `tools` and `system` content come earlier in the order, so they are covered too, together with the preceding messages and the marked block itself. Prompt caching works on this whole prefix, ordered `tools`, `system`, `messages`, and `cache_control` designates the block where it ends.